After a week of debate, a fitness app's team chose tabs over a sidebar for the workout history screen. The reasoning lives in a meeting nobody wrote up, and the screens carry vague names such as "v3 final". Designer Kofi is about to pass the prototype to an engineer.

Two small edits in Claude Design make it easier to build from in Claude Code. First, Kofi names the artboards (the individual screens) and components clearly, for example "Workout history, empty state", because Claude Code reads those names in the design. Second, he writes the decision down in a note on the artboard, saying why tabs won. Claude Code can read a note placed there. Notes are added from the toolbar, and the better habit is to write each decision down as it is made.